**Q: Someone on my team may have force-stopped a sandbox since the backup, but nobody remembers for sure. Can we use the normal restore steps for self-hosted Claude Managed Agents?**

Not directly. Uncertainty is enough reason to follow the "Keep a pause through a database restore" procedure. Skip it only when you're sure of two things: no agent was paused since the backup, and no sandbox was force-stopped since the backup.

The procedure exists because a database restore in self-hosted Claude Managed Agents lifts agent pauses that were applied after the backup, including pauses from risk detection. It doesn't replace the normal restore. It sends you back to the standard restore steps, so you end up running those as well.